**Between two `next_message` calls in Ruby, can I both ask a follow-up and raise the token limit?**

Yes, the beta tool runner in Anthropic's Ruby SDK has a call for each:

```ruby
message = runner.next_message

runner.feed_messages({role: "user", content: "Also check Boston."})
runner.params.update(max_tokens: 2048)

runner.run_until_finished
```

`feed_messages` takes a splat, so pass each message as its own argument and don't wrap them in an array. `runner.params.update` modifies the request parameters in place.

Used between steps like this, `feed_messages` does not take over the message history. The takeover happens only inside an `each_message` or `each_streaming` block, when you reassign `runner.params[:messages]` or call `feed_messages` there.